Two programming languages received Anthropic client libraries for the Claude API within two weeks of each other in 2025, both as beta releases. For a C# project, the launch date was September 8, and the library was the C# SDK at `anthropics/anthropic-sdk-csharp`. A PHP project could start earlier, on August 27, with the PHP SDK at `anthropics/anthropic-sdk-php`.